**More than one setting can get a Claude Sonnet 5.5 request rejected**

Code being adapted for Claude Sonnet 5.5 can still be refused after the legacy `budget_tokens` thinking configuration has been replaced with `thinking={"type": "adaptive"}`. Three other Messages API parameters meet the same kind of rejection whenever they differ from their defaults, whether or not the request uses extended thinking (step-by-step reasoning before the answer). Those three are `temperature`, `top_p` and `top_k`.